**Can I treat file checks as a complete block on unwanted content?**

*I want to tell leadership that once upload checks are on, no disallowed file can reach Claude. Fair claim?*

Don't make that claim. A file check, the beta Inference hooks feature for Claude Enterprise in which your AI security server allows or denies uploads, is not a hard boundary. It covers some uploads on claude.ai, but not every Claude product and not every route by which content reaches Claude. Pasted text gets no file check, for example, and text synced from Google Drive isn't checked or isn't always checked. A member who sets out to get around the check can do so. An accurate statement is that covered uploads can be refused before they're stored.